If an update to a user's Claude Code plugin selections changes the enabled state of a single plugin, the Compliance API feed (`GET /v1/compliance/activities`) reports that plugin's state before and after. The earlier state is null when the plugin did not exist before the update, and it is also null when several plugins changed, so a null there has two possible meanings. The earlier state is the `previous_value` field and the resulting state is the `new_value` field of the `claude_code_user_plugins_updated` activity.